For computational biology, one customer quoted on Anthropic's life sciences page recommended a particular Claude model as a great choice. The customer's assessment of it reads: "The model is excellent at coding, reasoning about biology, and understanding scientific figures." The version that received this praise in the testimonial was Opus 4.5.